Priya maintains a chatbot that answers questions from her company's internal handbook. After every prompt change she reads a hundred answers by hand and ticks them off in a spreadsheet.

The end-to-end evaluation in the Claude Cookbook guide "Retrieval augmented generation" (published July 2, 2024) automates that chore. RAG means giving Claude retrieved documents to answer from. In the evaluation, a Claude model acts as judge and compares each generated answer with a reference "correct answer". It replies in XML, shaped like this:

```xml
<content>
<explanation>The Generated Answer is correct.</explanation>
<is_correct>true</is_correct>
</content>
```

The `<content>` element wraps two things: an `<explanation>` of the reasoning and an `<is_correct>` value, either `true` or `false`. Priya can tally the verdicts for accuracy and read explanations for the failures. The recorded run used Claude 3.5 Sonnet as judge.